`quote-build`, the claude-for-manufacturing plugin's skill that consumes the intake form, blocks an entire inquiry in three situations set out in the intake form contract. The first is `bid_decision_state` set to `declined`: the estimator has declined the inquiry, and reopening it is a new decision, not a quote. The second is `inquiry_state` set to `superseded`: a later revision of the inquiry exists, and that one is quoted instead. The third is an absent `field_sources` object, because without provenance the estimator cannot verify anything.